Two deletions that look alike end differently on a Claude Tag Bundle attached to a project or to a whole Enterprise Grid. Deleting a credential is permitted, while deleting a domain entry fails with `400`, as do edits to instructions, repositories, or plugins and additions of credentials. The Claude Tag API, in beta for Claude Enterprise organizations only, treats those attachments as unsupported and reports the refusal as `bundle_attachment_not_supported`.